A Claude API response that stops partway through a sentence or even a word may have hit its hard output limit, the point at which the API truncates generation. Such text might need post-processing. Using this cap to gain speed is therefore usually most appropriate when the answer appears right at the start, as in multiple-choice or short-answer replies. The parameter that sets the cap is `max_tokens`.